Exported copies of `ANTHROPIC_API_KEY` or `ANTHROPIC_AUTH_TOKEN` take priority over login profiles in `ant`, the Anthropic CLI for the Claude API, and a stale one is the number one auth trap. The reach of the override depends on the version. Before `ant` 2.17.0, either variable overrides every profile. From 2.17.0, a profile passed with the `--profile` flag is the single exception, and all other profiles, the active one included, still lose to the variable.